**Q: Design advice for a tool that scans a year of sales**

I'm about to write a tool whose runtime varies a lot, and Claude will invoke it from its code sandbox. Anything to plan for up front?

**A:** Plan around the deadline. Programmatic tool calling on the Claude API lets Claude call your tools from code in the code execution container (`code_execution_20260120` or later), and a result that takes longer than about 4 minutes causes a `TimeoutError` inside that code.

Two practices prevent it. First, put a timeout on your own tool execution, so that you respond before the window closes. An error message is a valid `tool_result` content. Second, consider splitting long operations into smaller chunks, such as one month of sales per call. Each call from code counts individually toward rate limits.